Having just started selling handmade furniture online, a woodworker plans to buy lumber two days after each sale, expecting every PayPal payment to be available by then. Is that a safe basis for a forecast?

The `gotchas.md` file of the cash-flow-snapshot skill, part of Anthropic's Small Business plugin, says it is not. It lists the assumption that all PayPal receipts settle in 1–2 business days as a mistake. According to the file, PayPal holds funds differently for disputes, new sellers and high-value transactions, so one flat settlement assumption produces overconfident inflow timing.

In place of a fixed figure, the skill tells Claude to measure the lag from actual `transaction_date` → `completed_date` pairs in the PayPal transaction history.